Once a first look at potentially blocking patents is finished, the lawyer is the one who decides what happens next, and Claude's job is to lay out the options as a decision tree. It starts from five defaults (draft the X, escalate, get more facts, watch and wait, something else) and adapts them to the triage at hand. The format comes from `## Outputs` in the ip-legal plugin's CLAUDE.md, and ending this way is an instruction of `/ip-legal:fto-triage` in Anthropic's claude-for-legal repository: "The tree is the output; the lawyer picks."